**Agent SDK workshop exercises and Claude Code**

Anthropic's Agent SDK workshop (the GitHub repository anthropics/agent-sdk-workshop) builds its exercises specifically around the Python API of the Claude Agent SDK. For that reason, Claude Code cannot be substituted for the SDK when working through them. A participant completes the exercises with the SDK itself, where the main agent is defined through `ClaudeAgentOptions` and invoked through `client.query()`. The restriction is about this workshop's exercises. Claude Code and the Agent SDK still rest on the same primitives, namely tools, sub-agents and hooks.